**I'm new to chaining Claude API calls. Is there a standard pattern people start with?**

Start with self-correction, the most common prompt chaining pattern with Claude. Prompt chaining breaks a task into sequential API calls, and the self-correction version uses three of them:

1. Claude generates a draft.
2. Claude reviews that draft against criteria you supply.
3. Claude refines the draft based on the review.

Keep each step as a separate API call. That separation lets your code log, evaluate, or branch at any point in the sequence. For instance, an app that writes product descriptions could log every review, run its own evaluation on the draft, or branch past the refinement call when the review finds nothing to change.